**Stopping tool calls during automatic summarization**

*My coding agent on Claude Opus 5.6 uses a bunch of tools, and now and then automatic compaction gives me `content: null` where the summary should be. Can I prevent that without stripping out the tools?*

Yes. With threshold compaction (the Messages API beta enabled by a `compact_20260112` edit), that empty `compaction` block appears when `tools` are defined and Claude Opus 5.6, or whichever supported model you requested, calls one instead of summarizing. Set the compaction `instructions` to a prompt that explicitly forbids tool calls, for example:

```text
Summarize the transcript inside <summary></summary> tags. Include relevant information in the summary for continuing the task in the next context window. Do not call any tools while writing this summary; respond with text only.
```

The last sentence supplies the prohibition. Message threads are an exception, because they don't accept `instructions`.